**Q: A colleague told me the Railway plugin for Claude Code auto-approves everything, so even a destructive command would run without asking me. Is that true?**

No, your colleague has only half of it. The Railway plugin does include a built-in hook that auto-approves Railway CLI (command-line interface) and API commands, so you don't need to confirm each one manually. The plugin's marketplace listing attaches an exception: "Destructive actions still require explicit confirmation." The auto-approval removes the repeated confirmation step for Railway CLI and API commands in Claude Code, while a destructive action waits for you to confirm it explicitly.